**`README.md` in anthropic-sdk-ruby**

`README.md` in the anthropic-sdk-ruby repository has a narrow job, as defined by the repository's CLAUDE.md. It covers installation, a first request and the requirements, and it links to the docs site once. Contributors are told not to add documentation there, and not to add links to individual docs pages or to Markdown guides kept in the repository. Documentation belongs on platform.claude.com/docs.